A handbook edit that shrinks a promised benefit gets flagged, with a note on jurisdictional risk, but Claude is told not to stop it from going ahead. Approval of handbook changes belongs to HR or legal leadership. In Anthropic's employment-legal plugin, this flag-but-don't-block rule is set by the promise check, the last workflow step of the `handbook-updates` skill.